**`"omitted"`: the `display` default that leaves thinking text blank (Claude API)**

`"omitted"` is a value of `display`, a setting inside the `thinking` request parameter of the Claude API. Under this value, thinking blocks still come back, each with a signature, but their `thinking` field holds no text. Many Claude models use `"omitted"` as their default, and the default varies by model, so a request that never mentions `display` often gets blank blocks. To receive text, add this line inside the request's `thinking` object:

```json
"display": "summarized"
```